`deleted_with_profile` and `cascade_trigger_credential_id` explain why an agent proxy rule was removed in a `ccr_agent_proxy_rule_deleted` activity from the Claude Compliance API (`GET /v1/compliance/activities`). The boolean `deleted_with_profile` is true when the rule was deleted as part of deleting its whole agent proxy profile, which `profile_id` names. The optional `cascade_trigger_credential_id` is set when a cascading DeleteAgentProxyCredential removed a rule that referenced the deleted credential through inject_credential. At most one of the two fields is set.